Devon administers cloud workloads for a retailer and is tired of pasting a long-lived key into each C# job that calls Claude. He would prefer that jobs authenticate with the identity they already have, that developers sign in interactively on their laptops, and that the exchanged token point at one particular workspace.

The Anthropic C# SDK added these authentication options in two releases on the same day, 2026-05-05. Version 12.18.0 added Workload Identity Federation, interactive OAuth and auth profiles, and it also added support for setting headers via env, that is, through the environment. Version 12.19.0 allowed targeting a workspace for OIDC (OpenID Connect) federation token exchange. Devon's jobs fit Workload Identity Federation and his developers fit interactive OAuth. Workspace targeting is on his list too, so 12.18.0 falls short and he requires 12.19.0 or later.